Mid-cycle seat changes on a Claude Team plan are treated differently depending on their direction. Adding members or upgrading seats during the billing cycle triggers an immediate charge for the prorated amount. Removing members produces no credit and no refund. What the organization gets instead is an open seat, which becomes available to assign to someone else.